When a React Native app that uses the Zoom Video SDK is run on Android from the command line, the project has to record where the Android SDK is installed. A Windows path is shown with its colon and backslashes escaped in the example from the partner-built Zoom plugin's setup guide (Anthropic's knowledge-work-plugins repository):

```properties
sdk.dir=C\:\\Users\\<user>\\AppData\\Local\\Android\\Sdk
```

This `sdk.dir` line belongs in the file `android/local.properties`.